**`Terminating` gateway pods during an MCP tunnel correction**

A `Terminating` pod in the gateway listing means that it is too early to restart a Claude Enterprise MCP tunnel on Helm. After setup passes in a domain or ID correction with a setup-issued server certificate, wait for any rollout to end and for this listing to show no such pod:

```bash
kubectl -n mcp-tunnel get pods -l app.kubernetes.io/component=gateway
```

Then restart the pods yourself, because the upgrade doesn't always replace them:

```bash
kubectl -n mcp-tunnel rollout restart deployment/mcp-tunnel
```